During an on-call shift, Marguerite notices that no new spans have reached one of her team's collectors. A colleague mentions that someone may have switched traces off, and she worries that the rest of the setup was wiped along with it. The Anthropic Terraform provider's `anthropic_beta_telemetry_destination` data source answers the first question through `traces.enabled`, a read-only Boolean that states whether the destination receives traces. On the second, a destination whose `enabled` is false keeps its other settings, so values such as `traces.content_mode` and `traces.max_content_bytes` are still in place.

```hcl
data "anthropic_beta_telemetry_destination" "oncall" {
  destination_id = "tdst_..."
}

output "receives_traces" {
  value = data.anthropic_beta_telemetry_destination.oncall.traces.enabled
}
```

If the output is `false`, the destination is not receiving traces. Its separate `state` block says whether it receives deliveries.